Switching Node versions inside WSL may stop working on a machine where Claude Code came from `npm install -g` and both Windows and WSL have their own nvm. Because the Windows PATH is imported into WSL by default, the Windows nvm wins. The usual culprit is a shell that never loaded the Linux nvm. One command loads it in the open terminal:

```bash
source ~/.nvm/nvm.sh
```

For a lasting fix, put the nvm loader in `~/.zshrc` or `~/.bashrc`:

```bash
export NVM_DIR="$HOME/.nvm"
[ -s "$NVM_DIR/nvm.sh" ] && \. "$NVM_DIR/nvm.sh"
[ -s "$NVM_DIR/bash_completion" ] && \. "$NVM_DIR/bash_completion"
```